The `us-east-1` fallback of the Bedrock clients exists only in 0.x of the `anthropic` Python SDK, where a client with no configured region issued a warning and used that region. Version 1.x removes it. With no region available, both `AnthropicBedrock()` and `AsyncAnthropicBedrock()` raise `ValueError`, and they do so at construction.

```python
client = AnthropicBedrock()  # 1.x: ValueError if no region is configured
```